An analyst has been handed an 800-page financial report and wants to put specific questions about it to Claude. He knows the answers are somewhere in those pages. What he lacks is a way to get the right passages in front of Claude without running into limits or making the answers worse.

Retrieval Augmented Generation (RAG) was designed for this problem. Claude needs access to the relevant content to help, but a massive document can exceed token limits, and too much text degrades performance. With RAG, the report is split ahead of time into smaller pieces, known as chunks, and the application extracts just the ones that matter for each query. A question about the company's prospects would bring in the Future Outlook material while leaving sections such as Risk Factors aside.